Anil's team is moving its builds from GitLab to Buildkite. He hopes to edit the existing rule that lets builds obtain Anthropic tokens and simply swap the provider that vouches for them.

That provider is the rule's issuer, and the Claude API's Update Federation Rule endpoint (`POST /v1/organizations/federation_rules/{federation_rule_id}`) cannot change it, because `issuer_id` is immutable. The `FederationRule` response reports the issuer in two fields, shown with the example's placeholder values:

```json
{
  "issuer_id": "issuer_id",
  "issuer_name": "issuer_name"
}
```

Anil can read both fields after an update to see which issuer a rule is tied to, but Buildkite builds need a different rule. GitLab and Buildkite are both well-known shared issuers, so rules on either must constrain tenant identity. Updates require an OAuth access token with the `org:admin` scope; Admin API keys are not accepted.